**`TeammateIdle` and end-of-turn `TaskCompleted` with `ok: false`**

`TeammateIdle` is a Claude Code hook event that supports prompt hooks (`type: "prompt"`), and `TaskCompleted` shares its behavior when it fires at the end of a teammate's turn. If the evaluating model returns `ok: false` in either case, the teammate goes idle by default and the reason appears in its transcript. Setting `continueOnBlock: true` sends the reason to the teammate and keeps it working.